A Claude Messages API response has no thinking block at all when Claude skipped thinking, and no `display` value in the `thinking` field alters that, whether `"summarized"`, `"omitted"`, `"updates"` or `"titles"`. A 400 error is a separate case. It results from pairing `display` with the `"between_tools"` or `"disabled"` type, neither of which takes additional fields, so `display` has to be removed from such a request.